**If HIPAA readiness gets enabled on Claude Platform on AWS and we change our minds, an admin can just undo it, can't they?**

No. The configuration is permanent from the moment it's enabled, and not even an administrator can disable it. Its reach is the whole organization, and it has to be enabled for this organization specifically, since it doesn't carry over from another Anthropic organization.

Because there is no way back, read up on the scope first. Check the feature eligibility table and the list titled "What HIPAA readiness does not cover" before enabling it. The HIPAA Implementation Guide at https://trust.anthropic.com/resources sets out the requirements, the covered features and the points to confirm with your Anthropic account representative.